**An Anthropic benchmark write-up quotes cache reads at $0.20 per million tokens. Can I plug that in for whichever Claude model I use?**

No. That figure was Claude Sonnet 5's list price, used to cost a test run on August 19, 2026, alongside cache writes at $2.50 per million tokens. Cache read prices differ by model, so no single figure holds for all of them.

For up-to-date numbers, use the Claude Platform Pricing page at platform.claude.com/docs/en/about-claude/pricing. It gives current per-token pricing for every Claude model, so you can look up the exact model you plan to call.